**Is Claude Duet still waitlist-only? I'm on a Team plan in the UK.**

The waitlist is gone, but the UK wasn't included in the launch. On December 10, 2026, Anthropic announced that Claude Duet, its proactive agent for work, was out of research preview and available with no waitlist in more than 150 countries. It was offered on iOS, Android, Mac, and the web to Pro, Max, Ultra, and Team subscribers. The exceptions were the EEA, the UK, and Switzerland, where Anthropic said it was working to add support. Enterprise plans were handled separately: they could request private beta access through their account team or by filling out the contact sales form.